**Seeing which built-in tools an agent ran**

Marisol builds a reporting assistant for a logistics firm on Claude Managed Agents. Her manager keeps asking what the agent did during a long session, and she has been guessing from the wording of its replies.

The session's event history records it directly. The Claude API's beta List Events endpoint, `GET /v1/sessions/{session_id}/events`, returns an `agent.tool_use` event each time the agent invokes a built-in agent tool. She can ask for only those:

```
GET /v1/sessions/{session_id}/events?types[]=agent.tool_use
```

Every such event has an `id`, the tool's `name`, the `input` map it was called with, and `processed_at`. Three more fields are optional: `evaluated_permission`, `evaluation` and `session_thread_id`, so her code should not assume they exist. Calls to MCP server tools and custom tools are separate event types, `agent.mcp_tool_use` and `agent.custom_tool_use`.